`zoom-meeting-sdk-electron`, the skill for Electron desktop apps in the partner-built Zoom plugin of Anthropic's knowledge-work-plugins repository, is marked `user-invocable: false` in its frontmatter, the metadata block at the top of its SKILL.md file. The same block lists six trigger phrases:

```yaml
user-invocable: false
triggers:
  - electron meeting sdk
  - zoom meeting sdk electron
  - embed zoom in electron
  - electron zoom bot
  - zoom node addon
  - zoom raw data electron
```